**Does Cogent use Claude internally too, or only inside what it sells?**

It uses Claude for both. Besides embedding Claude in its vulnerability platform, the cybersecurity startup Cogent relies on Claude to build that product. The team developed an AI-driven software development lifecycle that brings Claude into engineering workflows from specification through implementation and review. According to the Cogent case study on claude.com, this lets smaller teams move faster while still maintaining the high security standards that Cogent's enterprise customers require.